Yuki, a designer who codes her own prototypes on Linux, shares large screenshots with her terminal assistant and once saw them rejected for being too big. She also sets an environment variable to say where programs should keep their configuration, and hopes this tool respects it.

Claude Code 1.0.28 dealt with both matters. From that release, Claude Code resizes images before upload, and the stated reason is to prevent API size limit errors. The release also added support for this variable to the configuration directory:

```
XDG_CONFIG_HOME
```

With 1.0.28, the resizing of Yuki's screenshots is done by Claude Code before they are sent, and her `XDG_CONFIG_HOME` variable is supported for Claude Code's configuration directory.